Multiple trials are a required part of comparing Claude model and effort configurations on an eval. A trial is one full run of the eval with a fixed configuration, and repeating it matters because both the pass rate and the particular items an agent gets wrong change between runs. In the Claude Cookbook cost optimization guide (August 9, 2026), Sonnet at low effort on the Claude API missed claim CLM-010 in one trial and missed CLM-008 and CLM-009 in the next, with identical settings.